Ruta Perera runs operations for a small consultancy and has been asked to script how people join and leave the team's Claude workspaces. Before writing anything, she wants to know which actions the API offers for handling the people inside a workspace.

The Claude API's beta organization reference answers this with five Workspace Members endpoints, all under `/v1/organizations/workspaces/{workspace_id}/members`. They are List Workspace Members, Create Workspace Member, Get Workspace Member, Update Workspace Member and Delete Workspace Member.

```
GET    /v1/organizations/workspaces/{workspace_id}/members
POST   /v1/organizations/workspaces/{workspace_id}/members
GET    /v1/organizations/workspaces/{workspace_id}/members/{user_id}
POST   /v1/organizations/workspaces/{workspace_id}/members/{user_id}
DELETE /v1/organizations/workspaces/{workspace_id}/members/{user_id}
```

List and Create use the base path. Get, Update and Delete add `{user_id}` to point at one person. Ruta can plan her script around these five operations, noting that they belong to the beta part of the reference.